`StringEquals` controls which workspaces can encrypt and decrypt with a customer-managed encryption key (CMEK) on Claude Platform on AWS. In the KMS key policy, list each permitted workspace's compartment ID there, as the sample policy does:

```json
"StringEquals": {
  "kms:EncryptionContext:anthropic:compartment_uuid": ["<COMPARTMENT_UUID>"]
}
```

The list must include every workspace that the key is already attached to. Deleting this entry while keeping the `ArnLike` entry on `aws:SourceArn` lets every workspace in the AWS account use the key.